Midway through a software company's board meeting, the directors met without management for twenty minutes. Later, one director mentioned that he holds a stake in a vendor under discussion. The solo general counsel reviewing the draft wants to know how each event should show up.

Two questions on the review checklist in the board-minutes skill, part of Anthropic's corporate-legal plugin, address this:

```
□ Any executive sessions held? (Add separate executive session note if so)
□ Any conflicts of interest disclosed? (Director recusal to note if applicable)
```

If an executive session was held, the checklist calls for a separate executive session note. If a conflict of interest was disclosed, it calls for noting the director's recusal, where that applies. The skill works from materials and attorney input and does not capture real-time discussion, so she supplies both facts herself before the minutes are circulated.